In the Argo CD dashboard of a hotel housekeeping app, an entry for the company's Claude Enterprise MCP tunnel is already healthy. A developer who needs another install considers editing that entry instead of starting from scratch.

That edit would take out the working deployment: reusing the Application of a running tunnel stack replaces the stack. The tunnel stack is the set of components that the chart deploys to Kubernetes, including the tunnel client and the proxy.

The new install gets an Application of its own. Its name is the install's name, the one from the step that stored the connect token, and its destination is the namespace with that same name. The developer then pins the verified chart in the `source` block, adds the values under `helm.valuesObject`, and syncs.